`review_expiry_days` is the Terraform counterpart of CloudFormation's `ReviewExpiryDays`. Set either one when deploying the Enterprise Frontier Safeguards (beta) setup file to keep Safety Cases, Safety Notices and response files in an Amazon S3 Case bucket beyond the default of 2,555 days. The number also governs old versions: a file of these kinds that expires, or is replaced or deleted, remains as a noncurrent version for up to that many days. After deployment, the setup file asks you to leave the bucket's configuration alone except to set `ReviewExpiryDays`.